Marta, a freelance translator, has been testing a small glossary tool that calls the Claude API, paid for with the monthly allowance that came with her Max plan. Work is slow, so she wants to drop to Pro, and she wonders whether the balance in her Claude Console organization will vanish that same day.

It won't. Max, Ultra, and Team plans include monthly API credits for the Claude Platform. When a subscriber cancels, downgrades to an ineligible plan (Free, Pro, and Enterprise aren't eligible), or gets a refund, new credits stop arriving. Credits already received stay usable until they expire, and unused credits expire at the end of each billing cycle. Marta can look up the amount and expiry date on the Billing page in the Claude Console (platform.claude.com/spending/billing) and finish her testing before that date.